Each time a patent-search startup opens a new job, its backend builds a list of specialist agents and tries to pass that list along with the session request. A teammate suggests listing the specialists as tools instead. Neither location is right.

In Claude Managed Agents (beta; the SDK adds the `managed-agents-2026-04-01` header on `client.beta.agents.*` and `client.beta.sessions.*` calls), one agent acts as coordinator and delegates to a roster of subagents. That roster is configured through `multiagent`, a top-level field on the agent itself. It does not go on `sessions.create()`, and it does not go in `tools[]`.

The startup should work in two steps. First, update the coordinator agent so that it has `multiagent` set. Second, start a session that references that coordinator. The coordinator receives delegation tools automatically, and the backend still creates one session and reads one stream.